**Python Agent SDK v0.2.169 and nested agents**

Python Agent SDK v0.2.169 was the first release to bundle Claude Code v2.1.302 or later. It also marks a change in the `Agent` tool's default when `run_in_background` is omitted. Before this version, agents started by your subagents ran in the background by default, just as agents started by the main agent do. From v0.2.169, the calling subagent waits instead, unless the new agent's definition sets `background` to `True`.